Take a support agent who resolves 20 tickets a day before a Claude-based routing system is introduced. Resolving 22 to 24 a day afterward would match the target, which is an improvement of 10–20 percent following implementation. The count can be kept per hour instead of per day. Better routing is expected to lift this number, and the success criterion that tracks tickets resolved per agent is called agent productivity.